**Once the draft is done, does the board-minutes skill finalize it and email it to the directors?**

It does neither. The board-minutes skill in Anthropic's corporate-legal plugin (repository anthropics/claude-for-legal) states two limits here. First, it does not finalize minutes, because the draft requires attorney review before circulation. Second, it does not distribute minutes. The output goes to the attorney, who reviews it, edits it and circulates it through their own process. Sending the minutes to directors or committee members is therefore a step the attorney handles after review.